Before letting an AI agent touch the team's hand-written test library, an engineering manager asks for a list of the operations involved. He wants to know which ones look at cases and which ones edit them.

For TestDino, the testdino-manual-tests skill (in the TestDino plugin of the anthropics/claude-plugins-community GitHub repository) names six tools. Three are used to find and inspect material:

- `list_manual_test_suites`
- `list_manual_test_cases`
- `get_manual_test_case`

The other three are used for edits:

- `create_manual_test_case`
- `update_manual_test_case`
- `create_manual_test_suite`

The skill's preferred flow uses the first group to locate a destination suite and look at existing cases, and then the second group to make changes. All six deal with manual test cases and suites. Manual execution runs are a separate workflow that should use TestDino's manual-run tools.